`view` controls one thing on the memory list endpoints of Claude Managed Agents (beta): whether the `content` field is populated for each memory, a memory being a text document in a memory store. It has two allowed values:

```
view: "basic" | "full"
```

A tool that lists a store with ListMemories (`GET /v1/memory_stores/{memory_store_id}/memories`) uses this parameter to decide whether the documents' text is part of the result.